Claude Tag, Claude added to a team channel, can follow a pull request and post each CI result in the thread. It makes no difference who opened the pull request: it can be Claude's own or someone else's. A user who doesn't want to be notified about every result can ask Claude to tag them only when a check fails.